Tool use on the Claude API, where Claude asks application code to run a function, follows a protocol with five parts:

- `tool_use` blocks, in which Claude names a tool and supplies its `input`.
- `tool_result` blocks, in which the application returns the output.
- `tool_use_id` matching, which ties each result to the `id` of the call that requested it.
- `stop_reason` checking, where the value `"tool_use"` means that a tool call is waiting.
- `is_error` signaling, which marks a result as a failure.

Anthropic's "Build a tool-using agent" tutorial exercises all five in a calendar-management agent.